Can a Claude Enterprise organization give two departments two different encryption keys of its own? It cannot. The organization can have only one such key, and the protection it gives extends to the whole organization. This rule belongs to customer-managed encryption keys (CMEK) on Claude Enterprise, the feature in which your key wraps the data keys that Anthropic encrypts stored data with.